A newly promoted finance manager has her close files in one folder with Claude Cowork pointed at it, and she is staring at the chat bar unsure how to ask for the monthly explanation of the numbers. This prompt is a working model she can copy:

```
Draft this month's variance commentary for the monthly review. Compare actuals to last month and to budget, and for every line that moved more than 10% or $50K explain what moved and why, in plain English for a leadership audience. Write it to the close folder.
```

It states the two comparisons, sets a threshold for which lines deserve comment, names the readers and says where the output belongs. The prompt works in Cowork with or without the Finance plugin installed.